Whether reasoning survives a model change mid-conversation depends on direction. Going from `claude-fable-5` up to `claude-fable-5-2`, it carries over. Going from Claude Fable 5.2 to Claude Fable 5, or being routed to Claude Opus 5.5, later turns lack what Claude Fable 5.2 reasoned. The cause is which model can read which thinking blocks: Claude Fable 5.2 reads those of Claude Fable 5, while neither of the other two models reads those of Claude Fable 5.2.